Transcripts remain in place until a developer deletes them, because sessions in Claude Managed Agents are stateful resources. That includes sessions created with async tools turned on, the beta setting under which the agent carries on while its tools run. Apart from self-hosted Managed Agents under Legacy ZDR, async tools are not eligible for zero data retention, abbreviated ZDR.